A bakery-ordering app's developer wants one Claude workspace to keep its safety data in the company's own Amazon S3 bucket. She picks the bucket and saves, and an error about Human Review appears.

This comes from Enterprise Frontier Safeguards (EFS), a beta on Claude Platform. Two messages are handled alike: one says EFS needs Anthropic Human Review off, and the other says Anthropic doesn't offer Human Review of data in your own storage. Either way, the save changed nothing, so she has nothing to undo.

She rules out two causes first. Her organization needs Anthropic's approval to turn off Anthropic Human Review, and its policy must not require that review. If neither is the cause, she reloads the Claude Console page and saves again. Should the error come back, she contacts her Anthropic account team.